A developer building on Claude Managed Agents chooses among its built-in agent toolset, MCP toolsets and custom tools. The Anthropic-defined computer use and browser use toolsets can't currently be added there as agent tools. Those two client toolsets, typed `computer_toolset_20260801` and `browser_toolset_20260801`, are declared in the `tools` array of a Messages API request.